**Accent colors of the tres-recon-gaps dashboard**

The tres-recon-gaps dashboard, generated by the TRES Finance plugin for Claude Code, uses five semantic accent colors, each tied to a meaning. Blue `#4f8ef7` stands for a positive gap or INFLOW, and red `#f7614f` for a negative gap or OUTFLOW. Purple `#9d7fea` is for auto-fill actions, amber `#f5a623` for pending warnings, and green `#3ecf8e` for success toasts.